**Two hosts behind our Claude Enterprise MCP tunnel. Host A logged a `200` for the test call, host B logged nothing. Done?**

Not yet. With several clusters or hosts, you read the `mcp-proxy` log on each one and repeat the tool call until every one shows a new `request completed` line. Ask the organization member who is testing to have Claude use the connector's tool again, then run this on each Docker Compose host, in its deployment directory, within 2 minutes of the call:

```bash
docker compose logs --since 2m mcp-proxy | grep "request completed"
```

Look for the connector's hostname in `request_host` and `200` or `202` in `status`. One exception applies: if the procedure you're following names the install to test, you test that install rather than all of them.